When Anthropic's small-business plugin sets up a new business owner, it is meant to learn which tools the owner already has rather than steer them toward a product. Its onboarding therefore puts questions about three areas: bookkeeping, customers and mail. Proposing a vendor for any of them is ruled out. The plugin's connector neutrality rule, kept in `shared/connector-neutrality.md`, labels this instruction "Ask, never recommend."